The words you want a Claude Managed Agents agent to read sit at the bottom of several nested Go structs. Working outward in the Anthropic Go SDK's beta types, the string goes in a `BetaManagedAgentsTextBlockParam`, a pointer to that block is assigned to `OfText` on a content union, and a slice of those unions becomes `Content` on `BetaManagedAgentsUserMessageEventParams`.

```go
block := &anthropic.BetaManagedAgentsTextBlockParam{Text: "Summarize the repo README"}
content := []anthropic.BetaManagedAgentsUserMessageEventParamsContentUnion{{OfText: block}}
event := anthropic.BetaManagedAgentsEventParamsUnion{
    OfUserMessage: &anthropic.BetaManagedAgentsUserMessageEventParams{Content: content},
}
```